**Reading a full month of invoices from Zoho Books**

Ten is the default page size for the Zoho Books connector, and 200 is the ceiling on invoices, according to Anthropic's month-end-prep skill in the small-business plugin. A single page from `list_invoices` is not the whole month, so Claude is instructed to keep fetching pages according to the `has_more_page` flag. It is also told to choose the page size itself rather than accept the default, using the parameter `per_page`.